A project with a working eval runner for its Claude app keeps that runner. Before iterating over variants in a hillclimb loop, the developer confirms that it can resume a run, backs off, limits the wall-clock time of each case, writes failures to a sidecar file, and refuses to run a changed harness without approval. These are among the properties built into the claude-api skill's `runner-scaffold.mjs`, which is copied in only when no runner exists to adapt.